[**Organization settings > Tunnels**](https://claude.ai/admin-settings/tunnels) in claude.ai is where an Owner opens the tunnel pages needed for the cleanup after a Claude Enterprise MCP tunnel domain or ID correction. Owner here means Owner or Primary Owner. On the correct tunnel's page, the Owner revokes the setup tokens that were obtained for it. On the wrong tunnel's page, if another tunnel is involved, the Owner revokes the tokens and certificate authority (CA) used there, keeping any that one of its installs still uses.